**How a webhook-only EFS tracker falls out of date**

Stale customer records are the result when a platform tracks Enterprise Frontier Safeguards (EFS) on Claude Platform through webhooks alone. Three gaps come from the kind of change: marking a customer (which moves the status to `pending`), declining a user profile that holds no EFS approval, and deleting a user profile. Two more come from delivery: the endpoint was unregistered or disabled when the change happened, or the final retry failed. A scheduled check is needed in all five cases, since no `user_profile.program_status_updated` event reaches the platform for them.